**Q: Resuming my huge Claude Code sessions used to take ages. Did that ever get better?**

Two consecutive releases improved `/resume`, the in-session command for returning to an earlier session.

Claude Code 2.1.116 (April 20, 2026) made `/resume` significantly faster on large sessions, by up to 67% on sessions of 40MB or more. It also handled sessions with many dead-fork entries more efficiently.

Claude Code 2.1.117 (April 22, 2026) then made `/resume` offer to summarize stale, large sessions before re-reading them. The `--resume` command-line flag already behaved that way, and this release brought the slash command in line with it.